Reuse, translation and invention are the three patterns that shaped Legora's legal-AI agent. Some things the company could reuse from coding agents, some it had to translate, and others it had to invent. Legora Staff Software Engineer Jakob Emmerling presented this three-part account at Code with Claude, in the session titled "What legal agents inherit from coding agents: lessons from Legora."